**I explained when to use my Agent Skill in the body of `SKILL.md`. Isn't that sufficient?**

No, that information belongs in the metadata. Claude relies on the Skill's `name` and `description` when it determines whether to trigger the Skill for the current task, which makes those two fields particularly critical. At startup only that metadata is pre-loaded, and Claude reads `SKILL.md` only once the Skill becomes relevant.

Reread both fields and confirm that they clearly answer two questions:

- What does this Skill do?
- When should it be used?

A description that states the function and omits the occasions for use covers only half of what's needed.